Mei writes product descriptions for an online plant shop, using a Python script inherited from a colleague. The script dials down randomness with a custom `temperature`, and since she pointed it at Claude Sonnet 5.5 the requests have been refused. She tried changing the reasoning settings, assuming a clash there.

The reasoning settings are not the cause. On the Claude API, Claude Sonnet 5.5 rejects non-default values of `temperature`, `top_p` and `top_k`, and it does so with or without thinking (extended thinking being the reasoning Claude produces before its answer). Swapping `temperature` for a custom `top_p` or `top_k` fails too. Mei removes those arguments from her Python SDK call:

```python
import anthropic

client = anthropic.Anthropic()
response = client.messages.create(
    model="claude-sonnet-5-5",
    max_tokens=16000,
    thinking={"type": "adaptive"},
    output_config={"effort": "low"},
    messages=[{"role": "user", "content": "Describe a snake plant in 60 words."}],
)
```

The effort level she keeps controls how hard Claude thinks.